# Acceptance criteria for an in-house token minter used with Workload Identity Federation

This specification covers a service that signs JWTs for workloads, which then send them as the `assertion` in a Workload Identity Federation (WIF) exchange at `POST /v1/oauth/token` to obtain a short-lived Anthropic access token.

1. **Size.** No token exceeds 16 KiB, the most that Anthropic accepts for an assertion.
2. **Mandatory claims.** Every token includes `sub`, `iat` and `exp`.
3. **Timestamps.** At exchange time, `iat` is not in the future and `exp` is. Anthropic's leeway for clock skew is 30 seconds on `exp`, `nbf` and `iat`, so a minter whose clock runs two minutes fast produces an `iat` that fails when the token is exchanged immediately.
4. **Lifetime.** `exp` minus `iat` stays within the issuer's maximum. The default is 1 hour; a different maximum is configured per issuer in the Claude Console.
5. **One exchange per `jti`.** The minter adds a `jti` claim, so each exchange needs a newly minted token. With the issuer's `check_jti` field enabled, which is the default, Anthropic treats a repeated `jti` for the same issuer as a replay and rejects it. Leaving `jti` out would place tokens outside this check.
6. **Issuer string.** The `iss` claim is `https://tokens.corp.internal:8443`. That value is allowed as `issuer_url` because the issuer uses `inline` mode for its JSON Web Key Set (JWKS), where Anthropic never fetches the URL and only compares it to `iss` as a string. The same holds in `explicit_url` mode and in `discovery` mode with `jwks.discovery_base` set. Any URL that Anthropic does connect to, among `issuer_url`, `jwks.discovery_base` and `jwks.url`, must use `https` on port `443` with a public DNS hostname that resolves to public IP addresses, and it cannot be an IP literal.